Going from a question about an email audience to an immediate action is the workflow that Kit describes for Claude users. A creator might ask about subscribers, broadcasts or performance, then have contacts enrolled in a sequence, subscribers tagged, segments managed, or a broadcast drafted and scheduled. This works through a direct link between Claude and the creator's account at Kit, the email marketing service, and the link is called the Kit MCP.